**Briefing: the numbers on the Oracle AI Data Platform Workbench Spark Connectors listing**

*What it is.* Oracle AI Data Platform Workbench Spark Connectors is a Claude Code plugin that appears in the Claude plugin marketplace on claude.com. It provides connector skills for reaching data sources with Spark in Oracle AI Data Platform Workbench.

*How many skills it has.* The listing is not consistent on this point. According to its summary, the plugin holds 26 connector skills, spread across Oracle, OCI, SaaS, JDBC, object storage, streaming, REST, Excel and multi-cloud sources, with dedicated DB2 and Azure SQL guidance included. According to the longer description on the same page, it holds 18.

*How it was tested.* The longer description also reports a live validation. It says the plugin was run on the workbench cluster called `tpcds`, on Spark 3.5.0, and it records the outcome as "17 PASS / 4 ship-as-is out of 21 test rows". These results are the listing's own claim.

*Keeping the figures apart.* Five counts appear on the page, and they measure different things:
- 26 is the skill count in the summary.
- 18 is the skill count in the longer description.
- 21 is the number of test rows in the validation.
- 17 is the number of those rows marked PASS.
- 4 is the number of those rows marked ship-as-is.

The 21 counts test rows and matches neither skill total, so it should not be quoted as a third figure for the number of skills.